Every fixture in `managed_agents/example_data/`, the sample input directory for the Claude Managed Agents notebooks in Anthropic's claude-cookbooks repository, contains at least one planted trap or wrinkle. Examples include a dependency between two bugs, a stale documentation file that disagrees with the code, and a receipt sitting right on the edge of an approval threshold. Anthropic's stated goal is "to give the agent something to actually grapple with rather than a toy that always succeeds on the first try."